Filling in a Claude Platform federation issuer for a Kubernetes cluster in `inline` mode takes a URL and a list of keys. For the keys, take what is inside the `keys` array of the cluster's JWKS response, since the outer `{"keys": [...]}` wrapper is not registered. Fetch that response from inside the cluster:

```bash
kubectl get --raw /openid/v1/jwks
```

For the URL that Workload Identity Federation (WIF) records as `issuer_url`, extract the `issuer` field of the discovery document:

```bash
kubectl get --raw /.well-known/openid-configuration | jq -r .issuer
```